# Briefing: scope and limits of the matter-workspace skill

**Subject.** The matter-workspace skill belongs to the regulatory-legal plugin in the anthropics/claude-for-legal repository. It is a thin file-management layer for practitioners with several clients, keeping each engagement (a matter) in a separate folder and recording the active one on the `Active matter:` line of the practice-level CLAUDE.md.

**What it protects.** The practice-level CLAUDE.md contains a `Cross-matter context:` flag whose default value is `off`. The skill states that in this state a skill working in one matter never reads files from any other matter's folder, and it gives this confidentiality protection as the reason the setting exists.

**Working without a matter.** A user who wants only practice-wide context runs `/regulatory-legal:matter-workspace none`. The skill instructs Claude to write `none — practice-level context only` on the `Active matter:` line and to confirm the change with the user.

**What it leaves to others.** Four tasks fall outside the skill:

- **Conflicts checks.** These belong to the practitioner or the firm. The intake interview for a new matter records only what the user declares.
- **Retention.** Closing a matter archives it and does not delete it. The skill enforces no retention policy and treats that policy as out of scope.
- **Routing of outputs.** A substantive skill, meaning one that does the legal work, chooses where to write and what to write. The matter-workspace skill only tells it which folder is active.
- **Judgment on cross-matter reading.** Whether reading across matters is appropriate is not something the skill evaluates. It reads the `Cross-matter context:` flag and follows it.